The Model Context Protocol (MCP) had become the industry standard for connecting AI agents to applications, according to Anthropic's July 28, 2026 announcement "Bringing MCP 2026-07-28 to Claude." In the same announcement, Anthropic reported that MCP had recently passed 400M monthly SDK downloads. It put that figure at a 4x increase over the course of 2026.